A catering marketplace wants its agent to call booking tools with access tokens issued by the company's OAuth service, instead of a token pasted in by hand. The developer tries to store a credential for this on a new server, and the server won't accept it.

The feature is workload authorization grants in self-hosted Claude Managed Agents, which use vault credentials of type `wag`. They depend on `agent_identity.wag.authorization_servers`, the list of OAuth authorization servers to ask for an agent's access token. While that list is unset, the server accepts no new `wag` credential, and calls under any stored one fail.

The setting is file-only: it has no environment variable and goes in the YAML settings file. Two more pieces are needed:

- The agent identity settings, including `agent_identity.issuer` and exactly one place for the signing key.
- Entries in `mcp.allowed_hostnames` for the MCP servers that host the booking tools.